To see or control the number of agents a task is allowed to start, a user of the Abo Fles plugin from the Claude marketplace has four choices: let it be sized by tier (auto), give a number N for the current task, pick off, or pick ask again. The listing calls this control the agent gate, and its command is:

```
/agents
```